**`credentials.update` following a token refresh (Claude Managed Agents, Ruby SDK)**

`client.beta.vaults.credentials.update` brings a stored OAuth credential up to date in a Claude Managed Agents vault (beta), for instance after a token refresh. It takes the credential ID, the `vault_id:` of the vault holding it, and an `auth` hash. That hash carries `type: "mcp_oauth"`, the new `access_token`, a later `expires_at`, and a `refresh` hash with the new `refresh_token`.

```ruby
client.beta.vaults.credentials.update(
  credential.id,
  vault_id: vault.id,
  auth: {
    type: "mcp_oauth",
    access_token: "xoxp-new-...",
    expires_at: "2026-05-15T00:00:00Z",
    refresh: {refresh_token: "xoxe-1-new-..."}
  }
)
```